**Every OAuth integration I've built needed a callback URL registered. What redirect URI should I give Google for Claude Desktop's BigQuery connection?**

None. The OAuth client that Claude Desktop on third-party inference uses for Google's remote MCP servers is created with the application type **Desktop app**, and Google's Desktop-app clients accept loopback redirects automatically. A loopback redirect is one that sends the browser back to the user's own machine after sign-in.

So there is no redirect URI step when you create the client under **APIs & Services → Credentials** in the Google Cloud Console. Select **Desktop app** as the type, then copy the **Client ID** and **Client secret** for the server's entry in the Enterprise Admin Console.